**`/init`, `/doctor` and asking Claude Code about itself**

`/init` and `/doctor` are built-in Claude Code commands that guide you through setup. `/init` generates a starter CLAUDE.md, the file for your persistent instructions, for your project. `/doctor` runs a setup checkup that diagnoses installation and configuration issues and can fix them. Claude Code can also teach you how to use it: ask a question like "how do I set up hooks?" and Claude will explain.